To save resources, a bookkeeping app's help drawer connects only when the user slides it open. The question is submitted earlier, from a search box. Users who open the drawer a few seconds later stare at an empty panel until the whole answer drops in.

The drawer relies on live previews in Claude Managed Agents (beta), where a connection that passes `event_deltas[]` receives `event_delta` fragments of assistant text during generation. A connection opened after a model request has started receives no deltas for that in-flight event, even though it opted in correctly, and those deltas cannot be requested later. The complete text still comes as the buffered `agent.message` once the request finishes. For a typing effect, connect before the question is sent, as in this Python SDK call, and keep the connection open while the drawer is closed:

```python
stream = client.beta.sessions.events.stream(
    session_id=session.id,
    event_deltas=["agent.message"],
)
```